One template generates every IAM policy at a bike-rental company, and it stamps the production workspace's ARN into each statement's `Resource`. The admin tool built on those policies cannot read user profiles, see registered encryption keys, or open the audit log on Claude Platform on AWS.

Those actions belong to the account rather than to a workspace, so a workspace ARN does not grant them. Statements for these four groups need `Resource: "*"`:

- The user profile actions, such as `GetUserProfile`, which are account-scoped just as `ListWorkspaces` is.
- The external encryption key actions: `RegisterKey`, `GetKey`, `ListKeys`, `UpdateKey`, and `DisableKey`.
- `ListComplianceActivities`, which reads the Compliance API's Activity Feed.
- The Safety Cases actions, used to review messages that automated safety monitoring flagged.

The Safety Cases actions cannot be narrowed to one workspace or region, so only principals trusted with all of the organization's cases and flagged messages should get them.